`disableLocalConfigCache`, the Claude Desktop key that keeps only the organization ID and restrictions on disk between launches, has a side effect on diagnostics. While it is on, the app's crash reporting does not start on those devices. It does not stop all diagnostic data, however: error stack traces and performance timings still leave the devices unless `disableEssentialTelemetry` is on. The key exists since version 2.7032.0, and only the Enterprise Admin Console can set it.